An instructional coach wants assurance that a reading lesson made with Claude is tied to standards that were looked up before the writing began. Her teachers have the Learning Commons Knowledge Graph connected, the Claude connector that gives access to academic standards across all 50 states.

Step 2 of Anthropic's `k12-lesson-plan-creation` skill, titled Ground in standards, addresses her concern. When the Knowledge Graph is connected, Claude is told to follow the subject's section in `references/learning-commons-kg.md` and to make those calls before drafting. The skill treats this as more than a preference: leaving a connected graph uncalled is labeled a critical failure.

The coach should not expect a research recap in the conversation, though. The instructions have Claude pull out only what each call specifies and then move directly to Step 3, where the lesson is built, without summarizing the findings in chat.